**Our organization has a session-length policy for Slack. I'm assuming Claude Tag picks that up automatically?**

That assumption is wrong. Your organization's Slack session-length policy is not enforced on Claude Tag, and session length enforcement isn't a control that Claude Tag has, so don't count on the policy to limit its use.

If the goal is to limit who can use Claude in Slack, an Owner can turn on the access toggle under **Claude's access > Channels > Slack**, on the **Advanced** tab. It is labeled **Restrict to roles with Claude Tag access** on the Enterprise plan and **Restrict to your organization** on the Team plan.